Buried in a helper class of a bike-rental company's C# backend is the definition of its maintenance-planning agent: name, model, system prompt and tools, all passed to `client.Beta.Agents.Create`. The operations lead would like to read that definition and follow its changes without digging through application code.

For Claude Managed Agents (beta), the recommended practice is to describe agents and environments as files kept under version control, and to sync those files to the platform with the CLI command `ant apply`. The approach suits how agents work: they are persistent, created once and referenced by ID afterwards, so the running application has no need to build them.

The backend is left with the job of starting sessions through `client.Beta.Sessions.Create`, passing the agent's ID and the environment's ID. Creating agents or environments from C# remains possible when unavoidable, provided it happens in setup and the IDs are stored.